**Two numbers compared: `budget_tokens` and `max_tokens` in extended thinking**

A Claude Messages API request that uses extended thinking carries two token figures, and they do different jobs. Extended thinking is the deprecated mode, available on earlier models such as Claude Opus 4.5 and Claude Haiku 4.5, in which the developer assigns a reasoning budget per request.

| | `budget_tokens` | `max_tokens` |
| --- | --- | --- |
| Role | A target for thinking | The only hard limit |
| Relation to the other | At least 1,024 and below `max_tokens` | Above the budget |

Because the budget is a target rather than a cap, Claude Opus 4.5 or Claude Haiku 4.5 may end its reasoning long before the figure is reached. Code that must guarantee an upper bound should rely on `max_tokens`.

**Choosing the budget.** Short tasks start near 1,024 tokens. Complex tasks start at 16,000 or higher. Both are first guesses, to be revised after you look at results. Raising the number permits more reasoning, but each increase tends to help less and adds latency.

**The high end.** Once the budget goes above 32,000 tokens, timeouts become a concern, and the work should go through batch processing. A 40,000-token budget for analyzing a long contract falls in this range.

**The low end.** Setting `max_tokens` to 0 leaves no valid budget, and such a request can't have one. Cache pre-warming depends on that zero-token request, so it is unavailable with extended thinking.